**The warning line in `cma-server-admin bootstrap` output**

`cma-server-admin bootstrap`, which creates an environment and key for your own workers on a self-hosted Claude Managed Agents server, prints a caution among the worker's settings:

```text
# the agent gets an unrestricted shell that runs as you and can reach anything you can
```

Two practices answer it. Run workers in a container or VM that holds nothing you need to protect, and keep the server API key off every machine that runs workers.